"Keep it private" and "Share with your broader organization" are the two visibility settings offered when creating a classic Claude project on a Team or Enterprise plan. With "Keep it private," only the creator and the members they invite can view or use the project. With "Share with your broader organization," everyone in the organization can view and use it, where administrators have enabled that option.